**Same triage, new setup for the Sentry example**

People who set up the older claude-cookbooks version of Anthropic's Sentry triage agent have two changes to account for, and neither alters how the scheduled triage itself runs. One concerns the definition and creation of the vault, the environment and the agent. The other concerns the way the model is chosen. Those are the two differences listed for Sentry × Claude Managed Agents now that it lives in the claude-quickstarts repository.